An iPhone or iPad running a system older than iOS 26.4 or iPadOS 26.4 won't list Widgets under Add Widget. That version, together with the latest Claude app, is the minimum for custom Home Screen widgets in Claude for iOS, a beta on the Pro, Max, and Ultra plans. Only an iPhone with iOS 27 can use these widgets in the extra large size.